`/regulatory-legal:customize`, a skill in Anthropic's claude-for-legal repository, gives Claude a fixed sequence for editing a regulatory profile. Claude shows the current value, asks for the new value, explains what changes downstream, confirms, and only then writes the change to the config. One of the skill's guardrails is "One change at a time", which means Claude is not to re-ask the whole setup interview.